Even an eval that passes a soundness audit today needs attention later. When the judge scoring a Claude application's outputs drifts, it gets re-calibrated. When items saturate, they are made harder. When production turns up a failure mode that no case covers, a case is added for it. Maintaining an eval in these three ways, regardless of how any audit turned out, is called treating it as a living suite.